To check whether Claude in one Microsoft 365 app is linked to sessions in the others, a user can look at the add-in's sidebar. After the "Let Claude work across files" setting is on, a link to another Excel, PowerPoint, Word, or Outlook session shows up there. The markers that the Claude add-ins display for these linked sessions are called connected-app indicators.